Nadia leads a product team and wants a design partner, working in a Slack channel shared between the two companies, to get test results through Claude. Her shortcut is to reuse the team's existing setup, which includes several code repositories, and to paste in the team's notes about unannounced features.

In Claude Tag, the test system is reached by a federated connection, and the setup is a bundle, which can also hold other connectors and repositories. In a channel with guests or in Slack Connect (shared with another company), the people Claude answers can have it use the bundle's other connectors and repositories. They can also have Claude repeat the instructions it follows there.

Nadia should attach a bundle that holds only what the partner may use, and write custom instructions containing only what the partner may know.